Calling `memories.retrieve` on a Claude Managed Agents memory store always yields the head, the most recent state of that memory, however many edits came before. Memory stores are a public beta for text files that persist across sessions. The method does not return earlier states; those come from the memory version endpoints under `client.beta.memory_stores.memory_versions.*`, which expose the immutable snapshot taken at each mutation. In Python:

```python
mem = client.beta.memory_stores.memories.retrieve(memory_id, memory_store_id=store.id)
print(mem.content)  # current head
```